A CLI, SDK or direct API call that reads its key from an environment variable can authenticate from a Claude Managed Agents (beta) sandbox without the agent ever seeing that key. The sandbox receives an opaque placeholder, and the true value is swapped in at egress, as the request leaves. This works for clients that transmit the secret value verbatim. The mechanism is the `environment_variable` vault credential, whose `secret_name` key gives the variable's name.